Which tokens count after the server compacts a conversation depends on when they were spent. Those consumed by the current agentic turn ahead of the compaction stay charged, so the budget is not reset. Those from before the turn are not charged, including when a compaction at the turn's start summarizes them. The exception today is earlier-turn history that is still in the context, which keeps counting, because the exclusion covers only the budget carried across a server-side compaction. These rules govern task budgets, the Claude API beta behind `task-budgets-2026-03-13`.